A law student who already has an outline does not need to explain how it is laid out during setup of Anthropic's law-student plugin (claude-for-legal repository). Uploading the file is enough, because Claude is instructed to take the format from the document itself. The scripted wording is: "if you upload an existing outline, I read it and match your format rather than asking you to describe it." The cold-start-interview skill calls this approach "templates-first."